"Spot-check X%" is a trust level defined by `ai-tool-handoff`, a skill in the corporate-legal plugin of Anthropic's `claude-for-legal` repository, for checking results from a bulk-review tool such as Luminance or Kira. Under it, X% of the documents the tool flagged are sampled at random. For each sampled document, the actual clause is read and compared with the tool's extraction. A low error rate means the batch is accepted, and if errors are found the sample is widened.